**Q: Can I tag a Claude Managed Agents agent with our team name and ticket number without stuffing that into the prompt?**

Yes, `metadata` suits that. It's an optional object of arbitrary key-value pairs on the agent. Two optional string fields sit beside it, each with its own purpose: `system` holds the system prompt, and `description` describes the agent. A body for `POST /v1/agents` using all three:

```json
{
  "name": "Docs checker",
  "model": "claude-opus-5-6",
  "system": "Find broken examples in the docs and propose fixes.",
  "description": "Checks documentation examples for errors.",
  "metadata": {"team": "devrel", "ticket": "DOC-412"}
}
```

Here the instructions are in `system`, the summary of the agent is in `description`, and your tags are in `metadata`. You can omit any of the three, as only `name` and `model` are required.